**My MCP client received a schema in a dialect that my validator doesn't handle. I figured I could skip validation and carry on. Is that fine?**

No. Under the Model Context Protocol (MCP) specification 2026-07-28, clients and servers MUST validate each schema according to its dialect. That is the dialect declared in `$schema`, or the default, JSON Schema 2020-12, when `$schema` is absent. If the declared dialect is one your implementation does not support, you MUST handle the case gracefully by returning an appropriate error indicating that the dialect is not supported.

Suppose a schema declares `"$schema": "http://json-schema.org/draft-07/schema#"` and your client handles only 2020-12. The correct outcome is an unsupported-dialect error. Schema authors carry a matching duty: every MCP schema MUST be valid according to its declared or default dialect.